A CI job that runs Terraform against the Claude API authenticates through Workload Identity Federation, and it needs several things in place. A service account, an issuer and a rule must already exist. The job writes its identity token into a file. A federation profile then ties these together by pointing at the token file, organization, service account and rule. That profile lives in the configuration directory under `configs/<name>.json`. The Anthropic Terraform provider selects it when the job's `ANTHROPIC_PROFILE` variable holds the same `<name>`.